**An HTTP 404 for an unsupported MCP method**

Suppose a Model Context Protocol (MCP) client invokes a method that the server never implemented. Following SEP-2575, the "Make MCP Stateless" proposal from 2025-06-18, an HTTP server has to answer with status `404 Not Found`. Whatever the transport, the server must also send back a JSON-RPC error telling the client that the RPC is unsupported. That error carries code `-32601` and is called `Method not found`. SEP-2575 does not reflect changes made after its finalization, so confirm the behavior against the current specification.